**Q: A supplier gave a lot price, not a piece price. I assume the claude-for-manufacturing comparison puts 0 in the unit column and ranks it cheapest?**

It doesn't. Under the plugin's supplier-bid contract, when `breaks[].unit_price` is null, the `supplier-quote-request` comparison cell reads "not quoted per unit", with the `as_quoted` text (the supplier's own wording) beside it. The bid is left unranked at that quantity break, and the price is never displayed as 0. The contract's worked example has such a break:

```yaml
  - quantity: 200
    uom: each
    unit_price: null
    as_quoted: "$410 for 200"
```

The comparison may show $410 divided by 200, labelled *derived from a lot price, not quoted*, but it never ranks on that figure.